**Q: I group my Claude Code telemetry by `session.id`, like I do for terminal use. Is that the right key for cloud sessions too?**

Switch to `ccr.session.id` when the goal is telling cloud sessions apart. Its value is the session's `CLAUDE_CODE_REMOTE_SESSION_ID`, the identifier of the cloud session. By contrast, `session.id` is Claude Code's own session ID, and running `/clear` replaces it. Cloud sessions attach both attributes to OpenTelemetry metrics and events by default, under the control of `OTEL_METRICS_INCLUDE_SESSION_ID` (default: true), so you only need to change the group-by or filter in your queries. The `ccr.session.id` value can also be turned into the session's transcript URL.